When every new design from a team picks up the company's colors, type and components without anyone asking, the cause is usually that the organization has set a default design system, which Claude Design applies to any design the team starts. A teammate who wants something different has two choices that affect only them: choose a default of their own, or turn off the organization's default.